**I made the service account an admin. Why would I need to touch the rule too?** The goal is for our automation to manage Anthropic organization resources, like workspaces, through the Terraform provider.

On the Claude API, the role is only half of the requirement. A Workload Identity Federation profile can manage organization resources when both conditions hold:

1. The profile's federation rule grants the `org:admin` scope. Create this rule in the Claude Console.
2. The rule targets a service account whose `organization_role` is `admin`. The default role, `developer`, isn't enough.

You've met the second condition, so the `org:admin` rule is what remains. Even with both in place, the access has limits: Anthropic's federation permissions and constraints still apply to what the profile can do with organization resources.